For several months, a podcast show-notes generator has spent its full Claude Max allowance on Claude API calls. Its developer assumed that this steady spending would gradually move her organization up a level, and she keeps checking for a promotion.

The API credits included with Max, Ultra, and Team plans don't count toward moving a Claude Console organization to a higher usage tier. Their only effect on the tier is a minimum granted for linking the plan: at least the Start tier, or at least the Build tier when the monthly credits are over $200 USD. Beyond that, claiming the credits leaves the tier as it was. Her $100 USD Max credit gives her the Start minimum, and further months of these credits won't raise it, so she shouldn't plan growth around them.